One afternoon was enough for a product lawyer to build Anthropic's Legal plugin, working by directing Claude to memos, risk frameworks and policy documents that the team already had. Building one does not take an engineering team, because the format is markdown files that can be moved around, kept under version control and edited by anyone able to write a how-to doc. That format is how plugins for Claude Cowork are made.